**Document analytics in the Papermark plugin**

Papermark is a data room product, and its plugin for Claude brings reading analytics into a conversation. In the words of its Claude marketplace listing, the Papermark data room is the secure workspace where deal teams manage the documents that matter most to them. The listing says that the product is built for founders, venture capital, private equity and finance teams.

The analytics are page-level. A user can review them from Claude in natural language, and the stated aim is "to see exactly what buyers and investors are reading." A founder who has shared a document with an investor, for instance, could ask Claude about reading activity page by page.

Four of the plugin's listed tools have "analytics" in their names, each paired with a different object:

- `get_dataroom_analytics`, named for the data room
- `get_document_analytics`, named for the document
- `get_link_analytics`, named for the link
- `get_view_analytics`, named for the view

A fifth tool, `get_visitor`, sits beside these four in the tool list and takes its name from the visitor. All five names begin with `get_`. Taken together, they cover five subjects that a deal team might ask Claude about: a data room, a document, a link, a view and a visitor.